Rewind is a Claude Code feature for jumping back to any previous message in a session and re-prompting from there. It is invoked by double-tapping Esc or by running the slash command:

```
/rewind
```

The messages that come after the chosen point are dropped from the context, the material the model can see when it generates its next response. Anthropic describes the feature in its April 15, 2026 guide on Claude Code session management.